Tool-set swapping, where each application mode sends its own `tools` list, defeats prompt caching on the Claude API. Tools render at position 0, so every swap invalidates the entire cache. Two designs give an application modes while keeping the list stable. One supplies Claude with a tool that records the mode transition. The other passes the current mode as message content. In either design the tools should be serialized deterministically, sorted by name, so that their rendered bytes are the same on every request.